A local history society has decades of interview transcripts to index by person and place. Its volunteer programmer wrote a loop that sends one transcript to the Claude API, sleeps for a while, and sends the next, so the backlog does not crowd out the question box on the society's website. Nobody needs the index this week.

That job matches the Batch tier, one of Anthropic's three service tiers alongside Standard and Priority Tier. Batch is the best choice for asynchronous workflows, meaning work where no one waits on an immediate reply, that can wait or that benefit from being outside an organization's normal capacity. Indexing meets both conditions.

The website's question box can stay on Standard, the default tier with best-effort availability. Priority Tier is open only to organizations with an existing capacity commitment, and service tiers as a whole are a legacy feature.